Getting, listing, patching and deleting event connections and subscriptions can be done through Claude with tools whose names begin with `event-subscriptions`. Listing connections uses `event-subscriptions_scp_get_list_connections`, patching a subscription uses `event-subscriptions_scp_patch_subscription`, and deleting a connection uses `event-subscriptions_scp_delete_connection`. All four operations exist for both connections and subscriptions. This tool group belongs to the Sendcloud plugin, the Claude marketplace entry for the Sendcloud shipping platform.